Yusuf leads a backend team whose shared Claude Code memory looks empty one afternoon. He can't tell whether entries disappeared a few at a time or someone cleared everything at once.

The Claude Compliance API activity feed distinguishes the two cases. A `claude_code_team_memory_updated` activity records that Claude Code team memory shared with the organization was updated:

```
GET /v1/compliance/activities?activity_types[]=claude_code_team_memory_updated
```

Every such record has a required boolean, `deleted_all`, which is true when the entire team memory store for that scope was deleted in one request. Yusuf scans the results for `deleted_all` set to true and reads the required `actor` field on that record to find who made the request. He keeps paging until `has_more` is `false`, since a page may hold fewer than `limit` activities.